**Questions and answers: the actor type in Anthropic's memory stores beta API**

*What is `BetaManagedAgentsActor` for?*

It identifies who performed an operation. Anthropic's beta API reference defines it alongside the endpoints for memory versions, the records of changes made to memories in a memory store.

*Which forms can an actor take?*

There are four, and an actor is always one of them:

- `BetaManagedAgentsSessionActor`
- `BetaManagedAgentsAPIActor`
- `BetaManagedAgentsUserActor`
- `BetaManagedAgentsServiceAccountActor`

*When is the actor recorded?*

The API records it at the moment the operation happens. It is not updated afterwards.

*Does the ID in an actor always point to something that still exists?*

No. Because the actor is fixed at the time of the operation, the ID "may refer to a user, service account, API key, or session that has since been deleted," in the words of Anthropic's reference. If a service account performs an operation and is later deleted, the recorded actor still holds that account's ID. An actor ID shows who acted then, and it gives no assurance that the same party is present now.

*Does the actor say what kind of change was made?*

That is the job of another type. `BetaManagedAgentsMemoryVersionOperation` gives the kind of change that a memory version records, and its possible values are `"created"`, `"modified"` and `"deleted"`. The actor type covers who, and the operation type covers what kind of change.